`access_type` is an optional body parameter of the Claude API's `POST /v1/user_profiles` endpoint that says how the platform uses the API for the entity being registered. With `application`, the default, the profile is an individual end-user of a product that the platform builds on the API. With `passthrough`, the profile is a company to which the platform resells Claude access. The response includes an `access_type` field too, except under the legacy `user-profiles-2026-03-24` beta header, where it is absent.

```json
{ "access_type": "application" }
```